**Q: I assumed I could run `/demand-draft` cold, describe the dispute in chat, and skip the intake file. Will that work?**

No. The demand-draft skill in the claude-for-legal litigation-legal plugin starts by loading the intake for the demand, where `[slug]` names the demand's folder:

```
~/.claude/plugins/config/claude-for-legal/litigation-legal/demand-letters/[slug]/intake.md
```

The skill tells Claude to refuse if that file is missing. For material demands, it also tells Claude to refuse when the intake's strategic block is empty. Once the intake is in place, the skill loads the plugin's `CLAUDE.md` from `~/.claude/plugins/config/claude-for-legal/litigation-legal/`, which supplies your demand-letter practice, house style and seed-doc table (the documents that can serve as templates).